**Two clicks from testing to live**

Two clicks in the Claude Console move a Linked billing app out of testing when Anthropic invoices the owning organization for its API usage (invoiced billing, with no prepaid credits). No review follows them, so eligible customers can link straight afterward. An Admin who has finished setting up client authentication for this beta feature clicks **Publish app**, and when the dialog box opens, clicks **Publish app** there too.